"Prepared for review by your accountant — not tax advice." Claude is instructed to put that sentence at the start of each deliverable so that the work is framed as preparation for a CPA and not as advice on taxes. The same instructions state "Nothing is filed, ever." Both rules belong to tax-prep, the skill for quarterly estimates and 1099 preparation in Anthropic's small-business plugin.